**`BetaManagedAgentsBedrockSessionResource`**

`BetaManagedAgentsBedrockSessionResource` is a resource of a session's sandbox on Amazon Bedrock, as returned in API responses of the beta Claude Managed Agents API. A value of this type takes one of four forms: a memory store resource, an S3 mount resource, an S3 object resource or a sandbox path resource.

```
BetaManagedAgentsBedrockSessionResource = BetaManagedAgentsBedrockMemoryStoreResource or BetaManagedAgentsS3MountResource or BetaManagedAgentsS3ObjectResource or BetaManagedAgentsSandboxPathResource
```